**Q: My Claude Managed Agents session uses dynamic workflows. Sending `user.interrupt` should cancel the run too, right?**

It won't. In a Claude Managed Agents (beta) session with dynamic workflows, a `user.interrupt` event doesn't end any workflow run. Aiming it more precisely doesn't help: if `session_thread_id` names one of a run's threads, the interrupt stops nothing.

Pending tool calls follow a similar split. For child threads that don't belong to a run, an interrupt closes their pending tool calls. For a run's thread, don't depend on the interrupt to close them. You can recognize a run's threads in the thread list because only they have a non-null `workflow_run_id`.